**I'm new to this API and just want to test from a terminal. What does a curl call to fetch a plugin marketplace look like?**

Set `MARKETPLACE_ID` to the marketplace's ID, which begins with `marketplace_`, and `ANTHROPIC_API_KEY` to your key. Then call the Get Plugin Marketplace endpoint of the Claude API's Plugins API:

```bash
curl https://api.anthropic.com/v1/organizations/plugin_marketplaces/$MARKETPLACE_ID \
    -H 'anthropic-version: 2026-10-21' \
    -H "Authorization: Bearer $ANTHROPIC_API_KEY"
```

The key goes in the `Authorization` header as a bearer token. It must be an Admin API key with `read:plugins` or `read:org_audit`, or a Compliance Access Key with `read:compliance_org_data` while the Compliance API is enabled. The Plugins API is for Claude Enterprise organizations only and excludes organizations with HIPAA readiness enabled.